**Who decides the rules for how MCP contributors communicate? Can a maintainer just change them?**

The Model Context Protocol (MCP) project has a written communication policy that covers three things: its channels, when a channel may be private, and where decisions are recorded. That policy was adopted by SEP-994. A SEP is a Specification Enhancement Proposal, and the communication policy is changed through one as well, specifically a Process SEP. So the route to different rules is a Process SEP.

Conduct is handled by a separate document. The MCP Code of Conduct governs every MCP communication channel, so it applies on the Contributor Discord, in GitHub Discussions and Issues, and everywhere else the project talks.